Windows administrator Ben signs in to Claude Code with a claude.ai account and has Git Bash installed. After he set `DISABLE_TELEMETRY`, Claude began running his shell commands through Git Bash, which doesn't suit his PowerShell scripts.

His variable turned off feature-flag fetching, the step where Claude Code gets from Anthropic the flags that enable some features. In that state, claude.ai and Console accounts on Windows with Git Bash installed don't get the PowerShell tool by default, and shell commands are routed through Git Bash.

Ben can opt in explicitly before launching:

```powershell
$env:CLAUDE_CODE_USE_POWERSHELL_TOOL = "1"
claude
```

His colleague's laptop has no Git Bash and needs no change, because on Windows without Git Bash the PowerShell tool stays on even with fetching off.